**Offloading AI costs from an MCP server to its client**

A Model Context Protocol (MCP) server sometimes needs output from a language model, but its developer may not want the server to carry the cost and complexity of those calls. The server can instead ask the connected client to make the language model call, so both burdens land on the client side. MCP's name for this mechanism is sampling.